Contractors at a fitness-wearable company code with Claude Code through their Claude Console accounts. The project manager tracked them by API key until one contractor vanished from the sheet while still committing daily.

Keys are an unreliable handle here. When Claude Code creates an API key at sign-in, the key lives in the Claude Code workspace and its ID shows in `api_key_id`. After a sign-in without an API key, `api_key_id` is `null`. The stable handle in the Usage and Cost Analytics API (beta) is `actor`: it names the member for any sign-in method used with a Claude Console account. With the Python SDK:

```python
import anthropic

client = anthropic.Anthropic()

rows = client.beta.organization.analytics.usage.list(
    starting_at="2026-09-01T00:00:00Z",
    ending_at="2026-10-01T00:00:00Z",
    group_by=["actor", "api_key_id"],
    order_by="total_tokens",
)

for row in rows:
    print(row.group.actor, row.group.api_key_id, row.usage.total_tokens)
```